**We run our agent unattended, so I set `permissionMode: "bypassPermissions"` in the TypeScript Agent SDK. The sandbox is enabled, so it still contains everything, doesn't it?**

Not if `allowUnsandboxedCommands` is enabled, and its default is `true`. That `sandbox` setting lets the model ask to run a command outside the sandbox by setting `dangerouslyDisableSandbox: true` in the tool input. Combined with `bypassPermissions`, the model can execute commands outside the sandbox autonomously, with no approval prompts, apart from the actions that no permission mode auto-approves. In effect, the pairing lets the model escape sandbox isolation silently, and those commands have full system access.

To avoid the combination, set `allowUnsandboxedCommands: false` in the `sandbox` option or use a different permission mode such as `"default"`.